**Q: Quick way to tell whether my subdirectory CLAUDE.md is too long for Claude Code? And what then?**

Count its characters in Bash or Zsh:

```bash
wc -m path/to/CLAUDE.md
```

Compare the result with the per-file limit for on-demand files: 40,000 characters with a 200K context window, or with a 1M window, 200,000 on Claude Opus 4.6 and Claude Sonnet 4.6 and 150,000 on later models. Versions before v2.1.309 didn't apply this limit.

If you're over, trim the file or move part of it into one or more rules files. Splitting helps because each rules file is measured against the limit separately. A count under the limit means that size isn't why Claude is missing instructions.